Two output ceilings exist for Claude Haiku 5.5: 128K tokens on the synchronous Messages API, and 300k tokens in beta. An extraction task that expects about 200k tokens of output fits only under the second one. To get that higher limit, submit the work to `claude-haiku-5-5` through the Message Batches API and include the beta header that unlocks it:

```
output-300k-2026-03-24
```